Building once and integrating everywhere becomes easy when many products support the same open protocol. The AI assistants ChatGPT and Claude, the development tools Cursor, MCPJam and Visual Studio Code, and many others share such a protocol for connecting AI applications to external systems. It is the Model Context Protocol (MCP), which a wide range of clients and servers support.